**What's the `await`-able way to call Claude from Python? Full snippet please.**

Import `AsyncAnthropic`, the asynchronous client of the Anthropic Python SDK, in place of `Anthropic`. The `messages.create` call takes the same `max_tokens`, `messages` and `model` arguments as the synchronous version, but you `await` it inside a coroutine. Define that coroutine with `async def main()` and start it with `asyncio.run(main())`:

```python
import asyncio
from anthropic import AsyncAnthropic

client = AsyncAnthropic()


async def main() -> None:
    message = await client.messages.create(
        max_tokens=1024,
        messages=[{"role": "user", "content": "List three uses for a lemon."}],
        model="claude-opus-5-6",
    )
    print(message.content)


asyncio.run(main())
```

`AsyncAnthropic` is part of the base package, installed with `pip install anthropic` on Python 3.10 or later.